**Q: We got a review from somebody we've never even worked for, and I'm furious. What does the Small Business plugin's review-reputation skill suggest saying back?**

For an unfair or false review, Anthropic's review-reputation skill prescribes three things: stay calm, correct the one factual point, and stop. Its reasoning is that the reviewer is not the real audience. The audience is the next customer reading the exchange, who is watching how the business behaves under provocation. The skill's good example fits your situation: "We don't have a record of a service call at this address, so this may be a mix-up with another company. If we did work for you, call me at 555-0142 and I'll sort it out. — Ray"